Fast turnaround matters most in some applications, where each job is brief, narrowly defined and not dependent on the model's intelligence. For work of that kind, Claude Opus 4.8 can run at the bottom of the effort parameter, which tunes intelligence against token spend. That level is `low`. Keep in mind that even a task of moderate complexity may receive less thinking than it requires at this setting.